To get a browser viewer for a session from `ant`, the official CLI for the Claude Platform, a user runs `ant beta:sessions connect --web`. What the CLI process serves in response is a viewer packaged as a single file. In the anthropics/anthropic-cli repository on GitHub, that file sits in the `internal/sessions/web/viewer/` directory under the name `viewer.html.gz`.